Deciding which configuration options can affect each other takes evidence from the code. Two options count as connected when one logical setting can be written from several sources through precedence, when they share a protected resource or a point where a security check runs, when one is read only under some value of the other, when a normalization write has one value rewriting the other, or when a single predicate references both. Nothing else creates a link. The result is the interaction map, which Claude builds in step 3 of the Claude Security plugin's configuration interaction audit.